**Overview of sandbox setup for a customer-billed agent?**

*Before I read details, what's the sequence? We might use Claude Code or the Claude Agent SDK and haven't decided.*

The choice doesn't change the approach. The Anthropic SDK, Claude Code, and the Claude Agent SDK can each read a customer's access token from a credentials file in a configuration profile. For Linked billing (Claude Platform OAuth beta), the setup has four steps:

1. Add a profile at `configs/customer.json` with authentication type `user_oauth` and no `client_id`.
2. Write the access token to `credentials/customer.json` before the agent starts, and again after each refresh.
3. Point the client at the profile with `ANTHROPIC_CONFIG_DIR` and `ANTHROPIC_PROFILE`.
4. Unset every other credential, because each can take precedence over the profile.